**Brand-new host, up-to-date OpenSSH on my Windows PC, `sshTransport` never set, and Claude Desktop still used its built-in SSH client. Why?**

Look at your key file and the sign-in prompts. With `sshTransport` (the setting that chooses the client for SSH remote sessions) unset or `auto`, these two cases are among those that lead to the built-in client:

- The host's identity file in the app is a PuTTY `.ppk` file that the built-in client can read, such as a version 2 RSA key with no passphrase.
- The host asks for a password or a one-time code while a user waits, and Windows doesn't let the app start its sign-in helper.

To see the reason for your connection, search `ssh.log` in the logs directory for `this connection attempt uses`.